**Response time on the first turn back**

Cost is one factor in choosing a cache duration on the Claude API, and the speed of the request after an idle stretch is another. Anthropic observed on Claude Sonnet 5 and Claude Opus 5 that a turn sent after a pause could still respond with the latency of a warm cache, meaning one whose cached prefix is available to read. The configuration under which that held was prompt caching with the 1-hour duration.